**Q: What fields do I get per marketplace?**

Each object in the `items` list of the Anthropic Terraform provider's `anthropic_beta_plugin_marketplaces` data source has nine read-only attributes:

- `created_at`, an RFC 3339 timestamp
- `default_installation_preference`
- `id`, the plugin marketplace's ID, prefixed `marketplace_`
- `last_sync_ended_at`
- `last_sync_read_sha`
- `name`, which is fixed for the plugin marketplace's lifetime
- `owner`
- `source`
- `sync_status`

All of them are strings except `owner`, a nested object identifying the organization or the member whose personal plugin marketplace it is. The attributes `last_sync_ended_at`, `last_sync_read_sha` and `sync_status` describe synchronization from a repository.